Marta builds a scheduling assistant for a dental clinic. To make Claude aware of the current day, she has been gluing a date sentence onto the front of every patient's message, which clutters the conversation history that she stores.

The Claude Messages API (`POST /v1/messages`) has a separate place for that kind of standing context: the system prompt. It can be passed as a top-level `system` field, beside `messages` rather than inside it, as an array of text blocks. Each block has `"type": "text"` and a `text` string.

```json
{
  "max_tokens": 1024,
  "model": "claude-opus-5-5",
  "system": [
    {"text": "Today's date is 2024-06-01.", "type": "text"}
  ],
  "messages": [{"content": "Hello, world", "role": "user"}]
}
```

If she sends this through curl in a single-quoted `-d` string, the apostrophe must be escaped for the shell, as in `Today'\''s date is 2024-06-01.`